**I keep forgetting to top up our Claude API credits. As far as I know, buying them manually is the only option. Am I missing something?**

You are. The Claude Console has a feature called auto-reload, which purchases additional credits automatically when your balance falls below a threshold that you set. It addresses your problem directly, because an organization on prepaid credits that runs out can't call the Claude API or use the playground until more credits are added. You configure auto-reload in the Credit balance section of the Console Billing page, where you choose the balance that triggers a purchase and the balance to reload to.